**Stopping tool calls partway through a response**

With Inference hooks, a Claude Enterprise organization's AI security server, the HTTPS service Anthropic asks for verdicts, can halt tool calls after a response has begun. Answering HTTP 200 with `{"action": "deny"}` stops every one of the calls. The response then ends with the error used for denied prompts, carrying the `deny_reason` text the server supplied. Any text already delivered ahead of the first tool call stays delivered. Answering `{"action": "allow"}` runs the calls and lets the response go on. The request being answered is a tool call frame, whose verdict format and rules match those for prompts.